**One message per tool result, or one message for all of them?**

*Question:* Claude called a weather tool and a calendar tool in the same response. I ran both at once. I was going to send each result back as it finishes, with a short note from my app on top. Is that OK?

*Answer:* Change both parts. When Claude uses parallel tool use (several independent tool calls in one Claude API response), collect the results and return every one of them in a single user message. Put the results first, and place any text, such as your app's note, after them. The time saving depends on doing this as well as on running the calls concurrently.